**Verifying that admin consent for Claude for Intune worked**

Seeing "Microsoft Mobile Application Management" on the "Admin consent" tab shows that an Entra admin's consent for Claude for Intune, the managed version of Claude for iOS, took effect. When that item is absent, selecting "Grant admin consent" on the page is the next step. The tab is on the Permissions page, reached in the Microsoft Entra admin center by going to Enterprise applications and opening the entry named "Claude for Intune (Public)".